The zoom-cobrowse-sdk skill is a reference skill in the partner-built Zoom plugin for Claude, kept in the anthropics/knowledge-work-plugins GitHub repository. Its error-code lookup sorts Zoom Cobrowse SDK errors into four categories. Session errors are 1001, 1002, 1004, 1011, 1012, 1013, 1015, 1016 and 1017. PIN errors are 1006, 1008, 1009 and 1010. The auth category holds a single code, 2001, and the service category likewise holds one, 9999.